Nadia runs evaluations for a legal-research startup. Her Go harness is pinned to an SDK release from mid-September 2026, and she has been asked to compare two newer Claude models side by side. She needs the lowest version that covers both.

The Anthropic Go SDK added them in consecutive releases:

| Version | Date | Added |
|---|---|---|
| 1.75.0 | 2026-09-22 | `claude-opus-5-5`, inline tool definitions and MCP tool-list pinning (beta) |
| 1.76.0 | 2026-09-28 | `claude-sonnet-5-5` and the `between_tools` thinking type |

Version 1.75.0 covers `claude-opus-5-5`, but `claude-sonnet-5-5` arrived one release later, so 1.76.0 is the version Nadia should pin for the comparison. It also gives her harness `between_tools`, a thinking type. If her tests use tools from MCP servers, the MCP tool-list pinning support that 1.75.0 added in beta is included in that upgrade.